**`/plugin marketplace update` and `claude plugin update`**

These two Claude Code commands deliver a plugin marketplace's changes to users who don't have background auto-update turned on. Inside a session, a user runs:

```text
/plugin marketplace update <name>
```

From the shell, a user runs:

```bash
claude plugin update <plugin>@<name>
```

Here `<name>` is the marketplace and `<plugin>` is the plugin. A new copy of a plugin arrives only when its computed version changes, and that condition applies equally to manual updates and to background auto-update.